The approval gates of the month-end-prep skill, in Anthropic's Small Business plugin, include two rules about the ledger. Claude must never run reconciliation on a month that has been filed, and it confirms that the books are still open before pulling any data. It must also never void or modify a ledger transaction directly. Its role is to surface flags, and the owner makes the resulting changes in the ledger.